The `headers` map on a Claude API telemetry destination (an organization's OpenTelemetry endpoint) cannot use reserved names, and the API rejects them. Examples are `host`, `cookie` and `user-agent`, along with any name beginning with `content-`, `proxy-`, `x-forwarded-` or `anthropic-`. When checking, the API treats an underscore as a hyphen, so `user_agent` is rejected just as `user-agent` is.